**Claude Models on Google Cloud (Anthropic managed) and CMEK prerequisites**

Claude Models on Google Cloud (Anthropic managed) takes its prerequisites for customer-managed encryption keys (CMEK) with Google Cloud KMS from Claude Platform, such as a workspace that retains data. Prerequisites tied to no product also apply, such as the Compliance API being on. The role is the exception: `roles/claude.admin`, an IAM role, replaces Organization Admin. Users of this product open the Claude Console from Google Cloud.